**`session.updated` event**

`session.updated` is emitted in a Managed Agents session (beta, Claude API) when an UpdateSession request changed at least one field. Apart from `type`, `id` and `processed_at`, it carries only what changed, drawn from `agent`, `budget`, `metadata` and `title`. The new configuration applies from the next turn. An update that only renamed the session produces an event like this:

```json
{
  "type": "session.updated",
  "id": "<event id>",
  "processed_at": "<date-time>",
  "title": "Release checklist"
}
```